A packaging designer has two jobs this afternoon: add a new label illustration to her company's brand library in Frontify, and update an existing box design with a corrected version. One of the files is reachable by a web link. She wants to know whether she can do this from Claude.

The Frontify plugin's listing in the Claude marketplace names four tools for creating and revising assets:

- `frontify_create_asset`
- `frontify_create_asset_from_url`
- `frontify_add_asset_revision`
- `frontify_add_asset_revision_from_url`

The names form two pairs. The first pair creates an asset, which fits the new illustration. The second pair adds a revision to an asset, which fits the corrected box design. Each pair has a version ending in `_from_url`, the one whose name matches a file she has as a link.